Making developers more productive across a global engineering organization without loosening strict security standards is the goal behind one cybersecurity company's use of Claude. That company is Palo Alto Networks, which accesses Claude through Google Cloud. A Claude Platform customer case study, titled "Palo Alto Networks accelerates secure software development with Claude and Google Cloud," calls it the world's largest cybersecurity company and gives its location as North America.